**Q: So I've set up an external key config for our organization, and I'm new to all this. Is there some way to have Anthropic check it against our own key system?**

There is. Anthropic's beta Organization API includes a Validate External Key endpoint, which validates an external key config against the customer's KMS (key management service). Send a `POST` to the config's path with `/validate` added at the end:

```
POST /v1/organizations/external_keys/{external_key_id}/validate
```

Replace `{external_key_id}` with the ID of the config you want checked. The `/validate` segment matters, because a `POST` to `/v1/organizations/external_keys/{external_key_id}` without it is the Update External Key endpoint, which partially updates the config.